**My co-investigators keep asking to add extra tests at each visit since participants will be there anyway. I recall the NIH/FDA protocol template discouraging that. Am I remembering right?**

You are. The NIH/FDA clinical trial protocol template, included as an asset of the `clinical-trial-protocol` skill in Anthropic's `anthropics/healthcare` repository, says the Schedule of Activities (Section 1.3, the visit-by-visit list of procedures) should include only procedures that contribute to participant eligibility and to study objectives and endpoints. Other procedures are not banned outright, but they "should be done sparingly and with consideration". The template gives two reasons: they may add unnecessary complexity, and they may detract from recruitment.